**How many podcast transcripts fit in one request?**

An audio archive wants Claude to find recurring themes across a show's back catalog. The transcripts total 640,000 words, and the developer needs a quick way to tell whether they fit in a 1M-token context window.

The answer depends on the tokenizer, which splits text into tokens. On the current Claude tokenizer, introduced with Claude Opus 4.7, 1M tokens is roughly 555k words or 2.5M Unicode characters. By that measure, 640,000 words is too much, and the catalog has to be split across requests. Models before Claude Opus 4.7 fit about 750k words in 1M tokens, so an estimate borrowed from those models would wrongly suggest that everything fits. For 200k tokens, the rough figure is 150k words. All of these conversions are approximations, so a margin is sensible.